**Tool descriptions are just documentation for the model, so surely only the schema is locked once Claude has started thinking?**

The description is locked as well. The Claude API's prefix check for preserved thinking, which runs on models such as Claude Fable 5.1, confirms that what came before a replayed `thinking` block hasn't changed, and it compares each tool as a full definition: name, description and `input_schema`. Suppose an agent has eight tools and you reword the description of one at turn 20. Every thinking block produced before that rewording becomes invalid, including blocks from turns that never called the tool. Treat all three parts of a definition as fixed text from the first request of a conversation to the last.